An integration contractor has a token and a folder of recorded sales calls. What she lacks is the address to send the request to and the overall shape of what goes in it.

The Zoom plugin for Claude, a partner-built plugin in anthropics/knowledge-work-plugins, answers this in its scribe skill's batch example. A Zoom Scribe batch job is submitted with a POST to `https://api.zoom.us/v2/aiservices/scribe/jobs`. Two headers go with it: `Authorization: Bearer $TOKEN` and `Content-Type: application/json`. The JSON body holds four objects, named input, output, config and notifications.

```bash
curl -X POST https://api.zoom.us/v2/aiservices/scribe/jobs \
  -H "Authorization: Bearer $TOKEN" \
  -H "Content-Type: application/json" \
  -d '{ "input": {...}, "output": {...}, "config": {...}, "notifications": {...} }'
```

Here the braces with dots stand for contents she fills in. In the example, input says where the audio is, output where transcripts go, config sets options such as language, and notifications names a webhook.